A contractor named Oyelaran is writing a Windows app that joins online lectures muted. He calls `Join()`, asks for the audio controller on the very next line, and gets nothing back.

The Zoom plugin's Windows Meeting SDK authentication guide names getting controllers before joining as a common mistake. Controllers are the objects that manage audio, video and chat, and their getters return `nullptr` until the meeting reaches `MEETING_STATUS_INMEETING`. The guide says to always wait for that callback, and its example fetches controllers from inside `onMeetingStatusChanged`:

```cpp
case MEETING_STATUS_INMEETING:
    g_inMeeting = true;
    SetupControllers();  // NOW safe to get controllers
    break;
```

`SetupControllers()` is where Oyelaran should call `g_meetingService->GetMeetingAudioController()`, check the pointer, and then call `JoinVoip()` and `MuteAudio(0, true)` to mute himself.